Sentry appears among the partner platforms for OpenTelemetry tracing of Claude requests, and its stated purpose is debugging broken code and misbehaving agents. Traces travel to Sentry over the OpenTelemetry Protocol (OTLP). A trace from the Claude API or the Anthropic SDK is the full record of one request, broken into spans for steps like a model request or a tool use. Debugging failed or slow requests is one of the uses of these traces.